Every field of a Ruby schema class answers three questions on one line: must it be present, what is it called, and what type does it hold? For a product listing returned through Claude's structured outputs (JSON that fits a schema), the answers read left to right:

```ruby
class Listing < Anthropic::BaseModel
  required :price, Float
  optional :tagline, String, doc: "a short selling phrase"
end
```

The Claude Ruby SDK takes the first answer from the choice between `required` and `optional`, the second from the symbol and the third from the type. Trailing keywords, among them `doc:`, `min_items:` and `max_items:`, are appended once the type is given.